**Q: Where do Claude Code Review results show up?**

They appear on the GitHub pull request itself. Code Review, available on Claude Team and Enterprise plans, posts its findings as inline comments on the affected lines, ranked by severity, and puts a summary in the review body.

Each review also leaves a check run on the pull request. It is named **Claude Code Review**, and its details list the findings. You can therefore read the results line by line beside the code or as a list in the check run. By itself, the review doesn't approve or block the pull request.